**Q: Quick way to check a Claude Code mod's slash command from the shell, with no interactive session?**

Run the command in non-interactive mode with `-p`, and load the mod with `--plugin-dir`. A mod is a Claude Code plugin with JavaScript or TypeScript event handlers, and `--plugin-dir` loads its directory for one session without installing it. For the tutorial mod `first-mod`, whose `/tally` command prints a count of Claude's tool calls:

```bash
claude -p "/tally" --plugin-dir ./first-mod
```

The output is:

```text
first-mod: Claude has made 0 tool calls since this mod loaded
```

The `first-mod:` prefix is the plugin's name, which Claude Code puts in front of the command's text. To check a different mod, substitute its command and directory. Use Claude Code v2.1.287 or later.